**Porting our plugin uploader from Python to Go. We had `max_retries` at zero. What's the equivalent, and do we still need it?**

In the Go SDK, use `option.WithMaxRetries()` with the value `0` on the client that uploads. Keep it if you want each call to send exactly one Plugins API request. By default the SDK resends failed requests itself, so one call can send the upload up to three times, and an attempt you never saw might have stored a version.

The setting's name depends on the SDK language:

| Language | Setting |
| --- | --- |
| Python | `max_retries` |
| TypeScript, PHP | `maxRetries` |
| Java | `.maxRetries()` |
| C# | `MaxRetries` |
| Go | `option.WithMaxRetries()` |